**How a retrieved ticket is shown to Claude**

To show Claude how a past ticket was classified, the Claude Cookbook's "Classification with Claude" guide pairs the quoted ticket text with its category inside XML tags:

```xml
<example>
<query>
"ticket text"
</query>
<label>
category
</label>
</example>
```

These pairs are gathered inside an `<examples>` block, which comes after a `<categories>` block of definitions and a `<ticket>` block containing the message to classify. The closing instruction reads "Respond with just the label of the category between category tags." Together these parts form the guide's retrieval-augmented generation (RAG) prompt, which its Python function `rag_classify` builds and sends to Claude Haiku 5.5.